**Q: Someone told me that in Cowork, Canva designs display properly when they're grouped in one response but break when listed one at a time. Is that a real thing?**

Yes, the gotchas file of the canva-creator skill (Anthropic's small-business plugin) describes it. Listing each design as a separate block ("Hero 1 / [image] / Hero 2 / [image]") makes the images render as broken gray "Show Image" placeholders. Presenting all the designs in a single grouped response triggers Cowork's side-by-side carousel, which renders correctly. The skill has Claude group them and add one prompt below the carousel, for example:

```
Here are 4 hero designs for Week 1. Scroll through the carousel
above and let me know which one to keep.
```